**Q: First contribution to anthropic-sdk-php here. Where should my new tests live?**

It depends on whether the class already has a test file. REVIEW.md, the review instructions for the Anthropic SDK for PHP, tells reviewers to report as Important a new test file for a class that already has one, so in that case add your tests to the existing file.

A class under `src/Lib/<Area>/` with no test file gets one under the matching test directory:

```
src/Lib/<Area>/     the class
tests/Lib/<Area>/   its test file
```

`<Area>` is a placeholder for the subdirectory name, which is the same in both paths.